**Reading refresh errors after the billing account is swapped or archived**

Token state and the kind of action together determine the refresh error in Linked billing (beta on the Claude API). Consider an app whose billing account, called the operator service account, was replaced with another. A revoked or expired token then draws `invalid_grant` from `auth.claude.com`. Had the account been archived, such a token could draw either of two errors, so the code alone doesn't reveal the token's state. A token that was still working is refused on each refresh in both situations, and that error is `unauthorized_client`.